Three roommates are sitting for different bar exams and wonder whether one practice tool can give each of them essays in the right shape. In essay mode, the bar-prep-questions skill of the law-student plugin (in Anthropic's claude-for-legal repository) sets the prompt's format by the student's exam and jurisdiction. The roommate in a traditional UBE state gets MEE format. The one in a jurisdiction giving the NextGen Bar Exam gets the NextGen integrated performance task / short-answer format, modeled on current samples released by the NCBE. The third, taking a state-specific exam such as California's or Louisiana's, gets that state's own essay format. If a student's practice profile lacks the exam format or jurisdiction, the skill tells Claude to ask before generating anything.